**Coming from fixed reasoning setups: my Claude tool agent seems to overthink simple lookups. What's the knob, and how do I tell whether turning it did anything?**

The knob is effort. In a Claude API agent loop that runs adaptive thinking (`thinking={"type": "adaptive", "display": "summarized"}`), adjusting effort changes how much Claude thinks. Judge the result with token counts, because the printed summaries don't show what the thinking cost. Run the same questions at each effort setting and total these values across all requests in a turn, shown here in the Python SDK:

```python
output += response.usage.output_tokens
if details := response.usage.output_tokens_details:
    thinking += details.thinking_tokens
```

Then set the per-turn totals side by side. Thinking is included in the output figure, so compare both numbers rather than adding them together.